**Our Claude organizations are linked. So one acceptance of the ZDR terms, and I only prep the organization where we click accept?**

Half right. With linked organizations you don't have to accept the Platform Zero Data Retention terms in each one; without a link, you accept in every organization from which you offer zero data retention (ZDR) to your customers.

The preparation, however, has to cover all of them. Accepting in one linked organization can also turn on ZDR in the others, and accepting too early can give ZDR to customers who aren't eligible. Before anyone accepts, separate eligible traffic from other traffic in every organization that you offer ZDR from. That rule holds whether or not the organizations are linked.